Events that seem to behave at random in a Zoom Meeting SDK Web integration point to a problem with listeners. Either the listeners were attached multiple times, or they were detached too early. This symptom-to-cause pairing is one of three in the Fast Decision Tree, step 7 of the Meeting SDK Web 5-Minute Preflight Runbook, which belongs to the partner-built Zoom plugin for Claude in the anthropics/knowledge-work-plugins repository.